**Example tool definition: `lookup_building_code`**

`lookup_building_code` is a sample Claude API tool, meaning a function exposed to Claude, that fetches one building code section by its identifier. Its `description` states both the action and the return value, the full text of the section. Its `input_schema` is an object with a single string property, `section`, which appears in `required`.

```json
{
  "name": "lookup_building_code",
  "description": "Look up a specific building code section by its identifier. Returns the full text of that code section.",
  "input_schema": {
    "type": "object",
    "properties": {
      "section": {
        "type": "string",
        "description": "The building code section to look up"
      }
    },
    "required": ["section"]
  }
}
```